Claude Code is an agentic coding tool from Anthropic. It reads a codebase, edits files, runs commands, and integrates with the development tools that a developer uses. As an AI-powered coding assistant, it helps with building features, fixing bugs, and automating development tasks. Its understanding extends to the entire codebase, and it can carry out work that spans multiple files and multiple tools. Claude Code is available in the terminal, in an IDE, in a desktop app, and in the browser.